**Printing spans for Claude calls from a C# application**

For a C# application to print a span for each Claude request, it needs the Anthropic C# SDK and an OpenTelemetry SDK with a console exporter. Starting with no OpenTelemetry SDK, run both commands:

```bash
dotnet add package Anthropic
dotnet add package OpenTelemetry.Exporter.Console
```

If the OpenTelemetry SDK is already in use, the second command isn't part of the setup, and only the `Anthropic` package has to be installed or upgraded.